**Service workers, WebSockets, redirects: I hear `context.route` misses them. How is each one handled?**

That's correct for a request hook like Playwright's `context.route` in a driver for the SDK browser toolset (beta, Python and TypeScript). A request hook is the function your automation library calls before each request.

- **Service workers:** block them.
- **Redirect hops:** check them with a hook that sees them.
- **WebSocket handshakes:** do the same, after rewriting the scheme.

The rewrite is needed because Anthropic's example check, `is_allowed()` (TypeScript: `isAllowed()`), ends by accepting only `http` and `https`:

```python
return parts.scheme in ("http", "https") and listed
```

It therefore refuses both `ws://` and `wss://` URLs. Change `ws://` to `http://` and `wss://` to `https://` first, so `wss://example.com/live` is checked as `https://example.com/live`.